A team planning to ship customer-paid Claude usage should allow for change: parameters, endpoints, and behavior may differ later in the beta, and production suitability isn't assured. The software is prerelease, and two sets of terms govern it, namely the Service Specific Terms and the team's own agreement with Anthropic, such as the Commercial Terms of Service. These conditions follow from the Beta Service status of Claude Platform OAuth, the offering that includes Linked billing.